Leila, a finance director, is ready to define a controller position, but the salary range hasn't been settled and nobody has decided how flexible the location can be. Last time she typed placeholder guesses into the spec, and people read them as final.

In Claude Cowork, she can handle this with one clause at the end of her new-role prompt: write the role spec in the standard format "and list what's still open for the recruiter." Asking for open questions as a separate list keeps undecided items, such as comp bands or location flexibility, out of the spec itself. They land on a short list for the live sync, the conversation she will have with the recruiter. The spec then holds what Leila has decided, and the list shows what the two of them still need to settle.